Porting a Managed Agents session update from `api.anthropic.com` to Claude Platform on AWS or to Google Cloud (Anthropic managed) leaves part of the request untouched. The version `2026-10-21`, the beta value `managed-agents-2026-04-01` and the media type `application/json` carry over as they are. In each platform's curl call to Update Session (`POST /v1/sessions/{session_id}`), those values appear under the header names `anthropic-version`, `anthropic-beta` and `Content-Type` respectively.